Time-to-assignment and average handling time are the two time-based metrics for support ticket routing, with Claude or without it. Time-to-assignment runs from submission to assignment. Best-in-class systems often average under 5 minutes, and near-instantaneous routing is possible with implementations that use a large language model. Average handling time covers the ticket from start to finish. Many organizations aim to keep it under 24 hours for non-critical issues, though benchmarks vary widely by industry and complexity.